**`safeQuery` for Zoom GraphQL errors**

`safeQuery` is the JavaScript error-handling pattern in the GraphQL reference of the partner-built Zoom plugin for Claude. It POSTs a query to the Zoom GraphQL API (beta), parses the JSON, and tests `result.errors && result.errors.length > 0`. If that holds, it logs the first error's `message` and `extensions?.code`, then throws an Error carrying the message. Otherwise it returns `result.data`.

```javascript
async function safeQuery(query, variables) {
  const response = await fetch('https://api.zoom.us/graphql', {
    method: 'POST',
    headers: {
      'Authorization': `Bearer ${accessToken}`,
      'Content-Type': 'application/json'
    },
    body: JSON.stringify({ query, variables })
  });
  
  const result = await response.json();
  
  if (result.errors && result.errors.length > 0) {
    const error = result.errors[0];
    console.error(`GraphQL Error: ${error.message}`);
    console.error(`Code: ${error.extensions?.code}`);
    throw new Error(error.message);
  }
  
  return result.data;
}
```